A person in two directory groups in Claude for Government may not receive a Config value that was locked for one of them. When the other group ranks higher in priority and has any configuration at all, its settings are the ones used for that person, and the locked value from the lower-priority group doesn't reach them. This is a limit of the group lock, which fixes a value for a group without holding members on that group's settings.